An agent's system prompt and tool definitions travel to the server once per thread, not once per turn. The Claude Messages API remembers them from the request that started the thread and applies them to follow-up requests of this form, which omit them:

```json
"thread": {"type": "continue", "previous_message_id": "<previous id>"}
```

Keep both values in your application anyway. If the conversation must be replayed, the fresh create request has to contain them again. This rule covers the `system` and `tools` fields on message threads, which are in beta; placing either on a continue request triggers a 400 error.